Recording a session to the Zoom cloud from a Linux C++ app takes a check and then a call. First ask whether recording can begin, and start it only if the answer is `ZoomVideoSDKErrors_Success`. In the Zoom Video SDK for Linux, `canStartRecording()` does the check and `startCloudRecording()` does the start. Both belong to `IZoomVideoSDKRecordingHelper`, which the SDK object (`video_sdk_obj`) returns from `getRecordingHelper()`. This pattern appears in the video-sdk/linux skill of the partner-built Zoom plugin in anthropics/knowledge-work-plugins.

```cpp
IZoomVideoSDKRecordingHelper* rec = video_sdk_obj->getRecordingHelper();
if (rec->canStartRecording() == ZoomVideoSDKErrors_Success) {
    rec->startCloudRecording();
}
```